Before a design review, a project lead at a small biotech wants to know what the written report on her team's computer-designed binders will contain, so that she can assign a reader to each part.

The validation dossier of the binder-gauntlet skill, published in the anthropics/life-sciences GitHub repository, is a markdown report with nine topics:

1. Binding evidence beyond the objective, with controls and the consensus call
2. Function/blocker
3. Specificity and species cross-reactivity
4. Robustness
5. Native context
6. Developability per design
7. Interface metrics (uncalibrated)
8. Candidates set aside and why
9. Not checked and why

"Beyond the objective" refers to checks that the design loop did not optimise against. The final two topics record which designs were dropped and which checks were left out, in keeping with the skill's aim of an honest dossier that says what was not checked.